Supersei CRM, the Claude marketplace connector for the Supersei sales CRM, has tools that reach beyond leads and tasks. Organisation tools include `create_organisation`, `change_organisation_plan` and `change_organisation_admin_email`. Billing and related tools include `create_billing_checkout`, `cancel_subscription`, `create_coupon` and `create_order`. Among the remaining entries in its tool list are `add_product_feature`, `add_knowledge` and `add_ticket_comment`.